Cardboard saves projects to the user's Cardboard account. Because of that, a project can be picked up in any chat, according to the Claude marketplace listing for this AI video editor. When the user is done editing, the project can be exported as a 4K MP4. Watching, changing and exporting the edit all take place in the chat.